**Hi all! We just shipped our first Claude Managed Agents project and would like a tracing tool built around agents. Suggestions?**

Three agent-focused partners for Claude's OpenTelemetry traces are Braintrust, LangSmith and Raindrop. Braintrust is an active observability platform for agents, LangSmith is an agent engineering platform, and Raindrop offers agent monitoring and simulations.

For Managed Agents, how you set up tracing matters as much as the vendor. Managed Agents turns show up only with API tracing, where an Admin adds a destination in the Claude Console or with the Admin API. Tools that run in a self-hosted sandbox show up only with SDK tracing, configured in code. Enabling both puts a request's SDK and API spans, the individual steps, into one trace.